Unpausing seemed like the obvious repair for a wedding-planning app whose weekly vendor roundup had stalled on an archived subagent. The developer's lead stopped him, because the agent version in use still pointed at that subagent.

For a scheduled deployment in Claude Managed Agents (beta, header `managed-agents-2026-04-01`), getting off an archived subagent or a retiring or retired model takes three steps in order:

1. Update the agent. Remove or replace the archived subagent, or make the agent changes that a retired model calls for.
2. Update the deployment with the same agent ID in `agent` (`Agent` in C# and Go). A deployment keeps its agent version until this step moves it to the latest one.
3. Unpause the deployment if it is paused.

Steps 2 and 3 in Python:

```python
client.beta.deployments.update(deployment.id, agent="agent_01ghi789")
client.beta.deployments.unpause(deployment.id)
```